**No 8D template on file for our plant. Does root-cause-capa refuse to draft the report?**

It still drafts one. The 8D is the eight-discipline corrective action report, and the root-cause-capa skill in the Claude for Manufacturing plugin normally writes it in the plant's or the customer's controlled template, captured during the `onboarding` skill. When the plant's 8D template is not available, the skill uses the standard eight-discipline structure instead. It also flags that the controlled template was not available, so the reader knows that the draft is not in the plant's own format.